**When the local VM starts for a chat**

Just two events start the virtual machine for a Chat conversation in Claude Desktop on third-party (3P): a turn begins with files attached, or Claude makes its first analysis call. The VM is local and isolated, and it is the one that tasks also use, although Chat gets a deliberately more limited environment where commands run independently of one another. This behavior belongs to advanced file analysis, the feature for running code against files.